**Choosing a bullet style for tear-sheet content**

Relationship entries in a company tear sheet get a different bullet style from earnings highlights, strategic fit, integration considerations and conversation starters. S&P Global's tear-sheet skill, in the GitHub repository anthropics/financial-services, has Claude render those four kinds of content with `createBulletList(items, "synthesis")` and the relationship entries with `createBulletList(items, "informational")`. Inside the function, the style argument selects the indent:

```javascript
const indent =
  style === "synthesis"
    ? { left: 360, hanging: 180 }   // 360 DXA left, hanging indent for bullet
    : { left: 180 };                 // 180 DXA, no hanging
```